**Q: One of my MCP servers is acting up in Claude Code for VS Code. Where do I reconnect it, log in, or get rid of it?**

Open the `/mcp` dialog by typing `/mcp` in the prompt box of the Claude Code VS Code extension. It's the same dialog you use to add Model Context Protocol (MCP) servers, and it also manages the ones you already have. From there you can sign in to a server, reconnect it, or turn it off.

Removal depends on the scope at which the server was saved. The dialog lets you remove a server saved at local, user, or project scope.